# Decision guide: which checking skill to use in Canva Design Skills - Automations.app

Several skills in Canva Design Skills - Automations.app, a Claude marketplace plugin made by Automations.app, examine Canva material that already exists. A skill here is one named workflow in the plugin. The four below look at different things, so the choice follows from the question being asked.

**Is the layout accessible?** Pick `canva-accessible-layout`. Its audit of a Canva layout covers four points: readable text, contrast, structure and alternatives.

**What should change in this design, and in what order?** Pick `canva-design-review`. The feedback it gives on a Canva design is specific, prioritized and actionable.

**Where did these assets come from?** Pick `canva-asset-rights-check`. It tracks provenance, meaning origin, for both Canva assets and supplied assets. The moment for it is before a client or commercial handoff.

**What does the brand approve for use?** Pick `canva-brand-kit-review`. The object under review is a Canva Brand Kit, and the skill maps the approved logos, color roles, typography and reusable assets.

| Skill | What it examines | What it does |
|---|---|---|
| `canva-accessible-layout` | A Canva layout | Audits readable text, contrast, structure and alternatives |
| `canva-design-review` | A Canva design | Gives specific, prioritized, actionable feedback |
| `canva-asset-rights-check` | Canva and supplied assets | Tracks provenance before handoff |
| `canva-brand-kit-review` | A Canva Brand Kit | Maps logos, color roles, typography and reusable assets |